**`/contact_center/skills`**

The path `/contact_center/skills` is the collection of skills in the Zoom Contact Center API. A GET request on it lists skills under the operation ID `listSkills`, and a POST request creates a skill under `skillCreate`. Adding a skill's ID to the path addresses that one skill, where GET reads it, PATCH updates it and DELETE removes it. The Zoom plugin in Anthropic's knowledge-work-plugins repository records the five operations as follows:

```
GET    /contact_center/skills            listSkills
POST   /contact_center/skills            skillCreate
GET    /contact_center/skills/{skillId}  getSkill
PATCH  /contact_center/skills/{skillId}  skillNameUpdate
DELETE /contact_center/skills/{skillId}  skillDelete
```